Some jurisdictions require a specific form of words when a law student signs a communication, so the local student practice rule has to be checked for mandatory sign-off language before relying on a template. That warning accompanies a client letter whose default signature reads "Law Student, Certified Legal Intern," followed by "Under the supervision of [Supervising Attorney]." Both the letter and the warning come from the `status` skill in the legal-clinic plugin of Anthropic's anthropics/claude-for-legal repository.